**Pausing hooks in Claude Code without deleting them**

To silence your Claude Code hooks for a while and keep their configuration intact, add `{"disableAllHooks": true}` to a settings file. A custom status line and a custom file suggestion command go quiet along with the hooks. User, project, local and managed settings files all accept the key, and the highest-precedence file wins when more than one sets it. Hooks that an organization deploys in managed settings can be disabled only from managed settings. Left unset, which is the default, or set to `false`, the key lets everything run.